**Briefing: the Ratehub Mortgage plugin for Claude**

Ratehub Mortgage is a plugin in the Claude marketplace, listed at claude.com/marketplace/plugins/ratehub-mortgage. Its tagline is "Find and compare Canada's best mortgage rates", and the listing page has an "Add to Claude" link for adding it.

*What Ratehub says it does.* According to the listing, the plugin finds the lowest fixed and variable mortgage rates in Canada. The rates come from two groups of lenders, which Ratehub calls the Big Banks and top mortgage lenders. Ratehub describes the rates as real-time and says that users can compare options side by side to find the best rate for their budget.

*How results are tailored.* Three details customize the results: the price of the home, the down payment and the location. Ratehub's claim is that supplying these details shows personalized mortgage rates "you can actually qualify for". That wording is Ratehub's own description of its product.

*Who it serves.* The listing names three kinds of users in the Canadian mortgage market. The first is the first-time home buyer, the second is the person renewing a mortgage, and the third is the person refinancing. For all three groups, Ratehub says that comparing real-time rates helps save time and money.